**Q: We have an authenticating proxy in front of Amazon Bedrock. Which auth option in Claude Desktop on 3P?**

A: Use identity provider sign-in, configured with `inferenceIdpOidc`. It is the approach for organizations that run an authenticating proxy in front of Amazon Bedrock, and it has no per-device prerequisite.

Users sign in with your organization's identity provider. The proxy then calls Amazon Bedrock with its own AWS credentials. Because of that arrangement, per-user identity is handled at your proxy, so that is where you look to tell one user from another.

During AWS setup you can skip creating an IAM Identity Center permission set, since that step applies only to the named-profile and in-app AWS sign-in approaches.